**Q: Checking the order of arguments: for a success-rate endpoint in the clinical-trial-protocol skill, `--p1` is the control group and `--p2` is treatment, correct?**

Correct. A success or response rate is a binary endpoint, and for a superiority design Anthropic's clinical-trial-protocol skill (life-sciences repository) passes the control-group proportion as `--p1` and the treatment-group proportion as `--p2`:

```bash
python scripts/sample_size_calculator.py \
  --type binary \
  --p1 [control proportion] \
  --p2 [treatment proportion] \
  --alpha [user provided or 0.05] \
  --power [user provided or 0.80] \
  --dropout [user provided or 0.15] \
  --design superiority \
  --output waypoints/02_sample_size_calculation.json
```

Both proportions run from 0 to 1, so a 60% control rate is 0.60. The remaining flags set alpha, power, dropout, the superiority design and the output file `waypoints/02_sample_size_calculation.json`.